**`display`: a setting for apps that show thinking**

`display` determines whether Claude 4.7 and later models, including Claude Opus 5.6, return thinking text through the Claude API. Left at its default, the thinking text comes back empty. Setting `display` to `"summarized"` makes the text appear. The setting matters to any application that presents thinking to its users and is migrating to one of these models, typically while also changing from extended thinking to adaptive thinking. Without it, such an application has no thinking text to show.